**Client-credentials grant with a Managed Agents vault: store the client secret or the token?**

Store the token. Secret substitution for `environment_variable` credentials in Claude Managed Agents vaults (beta) runs in one direction: a placeholder in the sandbox is replaced with the real value on outbound requests. Responses coming back are not redacted. If a client inside the sandbox uses the stored secret to run an OAuth client-credentials grant, or any similar call that fetches a session token, the returned token lands in the sandbox in the clear.

For exchange-based flows, perform the exchange in your own application, then put the resulting token in the vault as the credential's `secret_value`. The sandbox then holds only a placeholder for that token.